# Editing in Claude Design with only a keyboard

A design in Claude Design is a canvas of artboards. Each artboard holds layers, such as text, shapes, and images, and a layer can hold other layers. Much of the editing works from the keyboard, including moving, duplicating, deleting, grouping, and undoing. Two limits deserve attention.

The first concerns new elements. Placing a new text layer, artboard, shape, or note on the canvas needs a mouse or trackpad. A person who works without one can use the conversation beside the canvas and ask Claude to add the element, for instance "Add a text layer below the headline." After that, the usual keys apply: Return starts editing a text layer, and Escape or Tab ends the edit.

The second concerns the list of layers in the properties panel, which Cmd+\ (Ctrl+\ on Windows) opens. In that list, the row a person has moved to and the item selected on the canvas can be different things. The Up and Down arrow keys move between rows, while Return or Space selects a row's layer on the canvas. Delete, Backspace, and Cmd+X (Ctrl+X on Windows) follow the canvas selection and not the row. Suppose a logo is selected on the canvas and the person moves down the list to a background shape. Pressing Delete now removes the logo. Pressing Return on the shape's row first makes the shape the target.

The conversation is also a place to get a second opinion on the result. On request, Claude reviews a design for general usability, information hierarchy, contrast ratios, and accessibility, acting as a collaborator on the work it generated.